A systems administrator at a university department has inherited the technical setup of Phished. Her checklist has four items: register a domain, define outgoing mail settings, set up single sign-on, and add an entry to the list of what is allowed or blocked. She works in a local Claude instance and hopes to do the setup there.

Each item has a matching tool in the Phished connector, which is listed in the Claude Marketplace and connects Claude to an organization's Phished tenant. The domain is added with `create-domain`. Mail settings go into an SMTP profile, made with `create-smtp-profile`. Single sign-on, abbreviated SSO, is handled by `create-sso-configuration`, and an entry in the allow/block list is made with `create-allow-block-list-entry`. Phished's listing explains that its MCP server gives access to all endpoints in the Phished API, which is how configuration of this kind is reachable from Claude.